**I have a small single-agent Python app on the OpenAI Agents SDK with one tool, two guardrails and `Runner.run`. What does each piece become in the Claude Agent SDK?**

Each primitive has a counterpart, and your business logic doesn't need a rewrite:

- `@function_tool` becomes `@tool`, bundled into an in-process MCP server with `create_sdk_mcp_server`.
- `Agent` becomes `ClaudeAgentOptions`, with your instructions as the system prompt.
- `@input_guardrail` becomes a plain check that runs before the agent loop.
- `@output_guardrail` becomes a plain check on `ResultMessage.result` afterward.
- `Runner.run` becomes the `ClaudeSDKClient` context manager.

```python
async with ClaudeSDKClient(options=expense_options) as client:
    await client.query("Lunch with Acme, $47")
    messages = [m async for m in client.receive_response()]
```

Here `expense_options` is your `ClaudeAgentOptions`. This mapping was built against `openai-agents` 0.9.3, whose pre-1.0 API changes frequently, so re-verify the signatures on other versions.